**Closing a port without blanking the dashboards**

Diego, a site reliability engineer at a logistics firm, wants fewer machines able to reach the unauthenticated health port on his Claude Code orchestrator, the process that starts runners on demand in self-hosted environments (public beta, Team and Enterprise plans). His dashboards depend on Prometheus, which runs in a separate monitoring pod and scrapes the orchestrator's `/metrics` endpoint.

The `--health-host 127.0.0.1` flag serves `/healthz` and `/metrics` on loopback only, but every client that connects to the health port over the network stops working once it is set. Each client needs a check first, starting with Prometheus and the Kubernetes probes.

Because Diego's Prometheus scrapes from another pod, the flag doesn't fit. The same would hold for a scraper on another host. He leaves `--health-host` unset and restricts who can reach the health port using his own network controls.